A help desk team at a logistics firm asks Tomasz, their Go developer, for a "log this person out" button in the ticketing tool. The only action he has wired up so far takes the person out of the Anthropic organization, which is not what the tickets ask for.

The Anthropic Go SDK has a dedicated beta method for this: `client.Beta.Organization.Users.SignOut`. It takes a context, the user ID and an `anthropic.BetaOrganizationUserSignOutParams` value, and it calls POST /v1/organizations/users/{user_id}/sign_out. The call returns `(*anthropic.BetaOrganizationUser, error)`, the same user type that `Users.Get` returns. It is separate from `Users.Remove`, which sends DELETE to /v1/organizations/users/{user_id}.

```go
// body is an anthropic.BetaOrganizationUserSignOutParams
user, err := client.Beta.Organization.Users.SignOut(ctx, userID, body)
```